A manufacturing engineer who helped work out machining times for a part hears that the customer now wants a lower price on it. He asks whether the model has to be opened again and the times recalculated.

Under the `quote-build` skill in Anthropic's Claude for Manufacturing plugin, it does not. A price counter, meaning a customer's request for a different price, never reopens CAD and never re-runs the hours step, because nothing about the part changed.

Revisions are instead re-derived from the stored operation record, defined in `hours-ladder.md` under *The operation record*. That record holds the rung, path, setup and run per operation as priced. A price counter re-prices from it, and a quantity change re-amortizes setup from it. A drawing revision is handled differently, since it can change what every operation cuts, and there the hours are derived again.